Devin co-owns a bike repair shop, and his partner handles the books. He has no interest in scrolling through spreadsheet tabs. He wants to see on a single sheet of paper how the month went.

The file for him is `close-packet-[YYYY-MM]-summary.pdf`, which the month-end-prep skill in Anthropic's Small Business plugin exports alongside the month's workbook. It is one page long and contains four things:

- The month and business name sit at the top.
- The key figures are revenue, gross margin % and net income.
- The profit and loss (P&L) narrative written in Step 7 is included. This is a plain-English summary of the month, aimed at 150–250 words.
- The count of open action items appears if there are any.

To see which items are open, Devin can check the workbook's `Action Items` sheet.